**Decision guide: does an agent need credentials for the AWS MCP Server?**

"AWS MCP" is the Claude marketplace name for the AWS MCP Server, a managed server through which agents get secure access to AWS over MCP (the Model Context Protocol). Whether an agent must authenticate depends on the task it is given.

| Task | Authentication |
|---|---|
| Search AWS documentation | Not required |
| Retrieve service information | Not required |
| Execute AWS API calls | The user's existing IAM credentials |
| Run Python scripts in a sandboxed environment | The user's existing IAM credentials |
| Follow curated skills | The user's existing IAM credentials |

IAM stands for AWS Identity and Access Management. The credentials involved are the ones that the user already has.

As an example, an agent asked only to search the AWS documentation on a topic can proceed unauthenticated. If the user then asks the same agent to make an AWS API call or to run a Python script, the agent has to authenticate first. Curated skills sit on the authenticated side as well, so an agent without IAM credentials cannot follow one.

The server provides nine tools, and every name begins with `aws` followed by three underscores:

- `aws___call_aws`
- `aws___get_presigned_url`
- `aws___get_regional_availability`
- `aws___get_tasks`
- `aws___list_regions`
- `aws___read_documentation`
- `aws___retrieve_skill`
- `aws___run_script`
- `aws___search_documentation`